A million output tokens cost $75.00 on the model labelled most capable, $15.00 on the one labelled balanced and $4.00 on the one labelled fastest and cheapest, according to the API prices that the Claude Code ROI guide listed. The matching rates for a million input tokens were $15.00, $3.00 and $0.80. Those three models were, in order, Opus 4, Sonnet 4 and Haiku 3.5. The guide is part of the anthropics/claude-code-monitoring-guide repository.